**Q: When is it actually justified to let API keys do the risky Claude Admin API operations? I don't want to flip it just for convenience.**

Two situations call for it in a Claude Console organization. One is a tool that has no way to send an access token. The other is an automated job that must manage admins, such as inviting one or changing one's role. An access token from a federation rule can't manage admins, even with the `org:admin` scope, while an API key can under the exception. For a personal key or service account key, the linked account must itself be an admin.

The setting is **Allow API keys to perform sensitive actions**. While it's on, a leaked key lets its finder perform sensitive actions too, so turn it off as soon as nothing relies on it.